`REVIEW.md` can add team rules that Code Review, Claude Code's pull request review feature, should flag on every pull request. This is the fix when a rule the team cares about isn't being checked. Some `REVIEW.md` instructions need the root file on a protected default branch. An example list:

```markdown
## Always check

- New API routes have an integration test
- Log lines don't include email addresses, user IDs, or request bodies
- Database queries are scoped to the caller's tenant
```